A ranked-shortlist row in the Claude API cost report from `/claude-api cost-optimize` describes one lever, a way of cutting spend, under these required columns:

`Lever | Type (free win / tradeoff) | Savings ceiling | Data source (measured / usage logs / code estimate)`

A free win lowers cost with output quality intact, and a tradeoff exchanges cost for intelligence. The savings ceiling is given only in the unit tier that the underlying data supports.